**One checkup for everything you added**

Helen does freelance web work and has set up Claude Code bit by bit for different clients: a few skills, several MCP servers, a handful of plugins. Three of those clients are long gone, and she wants one list telling her what she can switch off.

The `/doctor` checkup in Claude Code fits, because it covers all three kinds of additions together. Helen runs it at the prompt of a Claude Code session on her machine:

```text
/doctor
```

The checkup lists each user-installed skill, MCP server, and plugin, and it recommends disabling the ones that were not used. Following that advice matters for plugins in particular: an enabled plugin can add tokens to every session, including sessions that don't use it, and those tokens count against her usage.